**When a lower score means a better match**

Vector database documentation often uses a measure on which 0.0 marks very similar vectors, 1.0 marks perpendicular vectors and 2.0 marks completely opposite ones. Anyone using it to retrieve text for Claude in a retrieval-augmented generation (RAG) pipeline should read a low value as a close match. That is the reverse of cosine similarity (the cosine of the angle between two embeddings), where higher is closer. The flipped measure comes from subtracting cosine similarity from 1, and its name is cosine distance.